A status board at an animation studio compares Claude events from the last few minutes with what engineers say they just did. New chats and uploads appear promptly, yet a deleted session is sometimes missing, and the board's author suspects dropped data.

The board polls the Compliance API Activity Feed (`GET /v1/compliance/activities`), where an activity is normally queryable within 1 minute of occurring. Two kinds are exempt from that figure. Some `ccr_session_deleted` activities take longer to show up, and Security posture activities can also take longer.

For ordinary types such as `claude_chat_created`, allowing a minute before comparing is enough. For the two slower kinds, an entry that is absent after a minute may still be on its way, so the board should show it as pending and query that time range again later.